**Surely adding the titles beta header is enough to switch on those thinking status lines? I didn't plan to change anything else in my Messages API call.**

The header alone isn't enough. Thinking titles, which are in beta, need three things together on the Messages API: a streamed request, `thinking.display` set to `"titles"`, and the `thinking-display-titles-2026-12-01` beta header. In Python:

```python
client = anthropic.Anthropic()

with client.beta.messages.stream(
    model="claude-opus-5-6",
    max_tokens=16000,
    betas=["thinking-display-titles-2026-12-01"],
    thinking={"type": "adaptive", "display": "titles"},
    messages=[{"role": "user", "content": "Outline a search index rebuild."}],
) as stream:
    for event in stream:
        match event.type:
            case "thinking":
                print(event.thinking, end="", flush=True)
            case "text":
                print(event.text, end="", flush=True)
```

Missing pieces fail differently. If the request doesn't stream, the API treats `"titles"` as `"omitted"`. If the header is absent, `"titles"` returns a 400 error.